A developer is moving a sales-spreadsheet analysis tool to Claude Managed Agents. The old cost sheet had a row for hours spent in the container that runs code, and the new sheet has both that row and one for session time. One of them is a double count. In Claude Managed Agents, session runtime replaces the code execution tool's container-hour billing model, and container hours are not billed separately on top of it.

The developer can delete the container row. Claude Managed Agents is billed on two dimensions: tokens at the model's standard rates, and session runtime at $0.08 USD per session-hour while the session's status is `running`. Those rates are Anthropic's and don't apply on Amazon Bedrock, where AWS bills Claude Managed Agents usage.